# Ruby cookbook: four header recipes for Claude API version 2026-10-21

In the Anthropic Ruby SDK release for API version `2026-10-21`, `Anthropic::Client` and `Anthropic::AWSClient` send the API key as `Authorization: Bearer <key>`.

## Send one request without the key

Setting `"x-api-key"` to `nil` no longer has this effect. Clear the other header:

```ruby
extra_headers: {"authorization" => nil}
```

An authentication token uses the same header, so this removes a token too.

## Send one request with another key

Put the second key in `"authorization"`, not in `"x-api-key"`:

```ruby
extra_headers: {"authorization" => "Bearer #{other_key}"}
```

## Send only an authentication token

No header override is needed. If older code removed `x-api-key` so that the token went out alone, delete that code. Converting it to remove `authorization` would discard the token. Then confirm that the token is the client's single credential.

## Satisfy a proxy that reads `x-api-key`

A middleware moves the key back, and it leaves requests alone when they don't carry the key:

```ruby
send_x_api_key = lambda do |req, nxt|
  next nxt.call(req) unless req.headers["authorization"] == "Bearer #{api_key}"
  nxt.call(req.with(headers: {**req.headers.except("authorization"), "x-api-key" => api_key}))
end

client = Anthropic::Client.new(api_key: api_key, middleware: send_x_api_key)
```

`Anthropic::AWSClient` has no `middleware:` argument, so that last line does not carry over. Supply the lambda with every request instead:

```ruby
request_options: {middleware: send_x_api_key}
```